**Sending too many bytes to the Claude API**

No single size cap covers the whole Claude API, because maximums are set per endpoint. On the first-party API, Messages and Token Counting requests may reach 128 MB, Batch API requests 256 MB, and Files API requests 500 MB. Going over the byte limit for the endpoint being called brings back status 413 with the error type `request_too_large`.